Standard Activity Feed event types in the Compliance API are where a Claude Platform organization's own activity is covered: its API calls, its admin actions and its reads of the Compliance API. Access Transparency uses the same feed for a different subject. Its `anthropic_access` activities record human views of covered content by Anthropic personnel, and the organization's own actions fall outside the feature.